No network access is involved when Claude Code loads plugins at the beginning of a session. The check of declared marketplaces is deferred until the session is already running, and it then happens in the background. The initial load can stay offline because Claude Code draws on two local things in `~/.claude/plugins/`: the plugin files in the `cache/` directory and the install records in `installed_plugins.json`.